A developer holding AWS credentials (an access key ID, a secret access key and a session token), a region and a workspace ID can cancel a Message Batch by signing a POST request with SigV4. The signing string is `aws:amz:$AWS_REGION:aws-external-anthropic`, and the workspace ID goes in a header. This is the form that the Cancel a Message Batch call takes on Claude Platform on AWS:

```bash
curl https://aws-external-anthropic.$AWS_REGION.api.aws/v1/messages/batches/$MESSAGE_BATCH_ID/cancel \
    -X POST \
    -H 'anthropic-version: 2026-10-21' \
    --aws-sigv4 "aws:amz:$AWS_REGION:aws-external-anthropic" \
    --user "$AWS_ACCESS_KEY_ID:$AWS_SECRET_ACCESS_KEY" \
    -H "x-amz-security-token: $AWS_SESSION_TOKEN" \
    -H "anthropic-workspace-id: $ANTHROPIC_AWS_WORKSPACE_ID"
```